An indie studio's online game has a lore-keeper character whose prompt the narrative designer edits by hand. It also lets players found guilds, and each new guild should automatically receive its own herald character. The lead programmer would like one rule for defining both on Claude Managed Agents.

Each character is an agent, a persisted and versioned configuration, and there are two ways to define one. The deciding question is whether a human maintains it. Human-maintained configuration favors version-controlled files synced with `ant apply`, a command of the `ant` CLI. Programmatic provisioning calls for the SDK's `agents.create()`, the in-code equivalent.

The lore-keeper therefore lives in a file that the designer edits. The heralds come from `agents.create()`, called once when a guild is founded, with the returned ID saved to the database. Calling it on every chat message would leave orphaned agents and add create latency.